A developer for a museum's Claude audio-guide service has pasted seven role policies from a template into her own provisioning scripts. She is unsure which parts to edit, and is tempted to tidy the trust conditions to match house style.

The permitted edits are limited. When you build the IAM roles for Enterprise Frontier Safeguards customer-owned storage on Amazon S3 (a beta feature that keeps Sealed Safety Data in your own bucket) with your own tooling, each copy from the CloudFormation template gets two adjustments.

In the trust policy, set the external ID to the value shown by the **Your own tooling** option, found in the **Create in AWS** step of the Claude Console's **Connect storage** dialog. Everything else there stays untouched, so the tidying is off.

In the permissions, swap the template's references for your own values, including your region and your KMS key's ARN.